**Chats are blocked, yet channel posts still appear**

Kenji manages IT for a video game studio. He cut Claude off from Teams chats because banter was cluttering search results, but Claude still quotes posts from the #level-design channel.

With Claude's Microsoft 365 connector on work or school accounts, chats and channels use different permissions in Microsoft Entra. Revoking Chat.Read, Chat.ReadBasic, ChatMember.Read and ChatMessage.Read blocks reading Teams chats. Channel messages stay readable unless ChannelMessage.Read.All is revoked as well, which is the one Kenji missed. Sending is controlled by a third group: revoking ChatMessage.Send, ChannelMessage.Send and Chat.Create blocks Claude from sending Teams messages. All of these revocations are made in the Microsoft Entra Admin Center. Some Microsoft Graph permissions overlap, so Kenji also checks his tenant's grant for others.